While building a small HTTP client for her company's admin tooling, Grace lists the headers that each call can carry. For the call that fetches the organization's federated access rules, she wants to know whether a version header is allowed and whether it is mandatory.

List Federation Rules, the Claude API endpoint `GET /v1/organizations/federation_rules`, accepts a header named `anthropic-version`. It takes a string and it is optional. A request that includes it looks like this:

```bash
curl https://api.anthropic.com/v1/organizations/federation_rules \
    -H 'anthropic-version: 2026-10-21' \
    -H "Authorization: Bearer $ANTHROPIC_API_KEY"
```

Grace models `anthropic-version` as an optional string in her client. Authentication is a separate matter and is required: the bearer value must be an OAuth access token with the `org:admin` scope, and Admin API keys are not accepted.